Service accounts, federation issuers, and federation rules are the three Workload Identity Federation resources managed through the Claude Admin API. A service account (ID `svac_...`) is a non-human identity that service account keys and Workload Identity Federation tokens act as. A federation issuer (ID `fdis_...`) is a registered OIDC identity provider whose tokens may assert workload identity for the organization. A federation rule (ID `fdrl_...`) maps an issuer's tokens to service accounts and scopes. The endpoints for all three require an access token with the `org:admin` scope.